**Sending, listing and removing files with the beta Files resource**

Sending a file to the API is a POST to /v1/files that yields `BetaFileMetadata`, and in the beta namespace of the Anthropic TypeScript SDK the method for it is called `upload`. Seeing which files exist is a GET on /v1/files that yields a `BetaFileMetadataPageCursor`, through `list`. Removing one is a DELETE on /v1/files/{file_id} that yields `BetaDeletedFile`, through `delete`. All three live on `client.beta.files`, where `client` is the SDK client; `params` below means request parameters.

```ts
client.beta.files.upload({ ...params });         // POST /v1/files
client.beta.files.list({ ...params });           // GET /v1/files
client.beta.files.delete(fileID, { ...params }); // DELETE /v1/files/{file_id}
```